**Q: I tagged the first message of my chat for prompt caching in the Messages API. It holds a long paper. Twenty turns later, none of the newer back-and-forth seems to be cached. What did I miss?**

The `cache_control` marker shows where the text to cache ends. The API caches everything from the start of the request up to that marker. Because you placed it by hand on one fixed message, it stays there while each later turn adds messages after it, and those newest messages aren't cached.

In a growing conversation, the text worth caching is the whole conversation so far. Automatic caching handles that: pass `cache_control` at the top level of the request, next to `model` and `messages`, and the API puts the marker at the end of each request for you.